Whenever a genealogy app's prompt template is rearranged, someone has to remember to move the reuse flag onto whichever piece of content now sits at the end. The team has started keeping a checklist for it, and the developer who owns the cURL script for `claude-opus-5-6` would rather stop picking the spot manually.

Prompt caching in the Claude Messages API can choose the position itself. Setting `"cache_control"` as a top-level field of the request body, at the same level as `model` and `messages`, makes the API auto-place the marker on the last cacheable block:

```json
{
  "model": "claude-opus-5-6",
  "max_tokens": 16000,
  "cache_control": {"type": "ephemeral"},
  "system": [{"type": "text", "text": "<research guidelines...>"}],
  "messages": [{"role": "user", "content": "What does 'second cousin once removed' mean?"}]
}
```

To verify hits afterward, the developer reads `usage.cache_creation_input_tokens` and `usage.cache_read_input_tokens` in the response.